Analysts at a property firm spend their mornings copying text from listing sites into Claude Desktop, then copying results back. Their administrator, Idris, wants users and Claude to work on the same web pages inside the app, which runs on a third-party (3P) deployment.

The built-in browser covers this. It is a browser in the app where users and Claude can open and work with web pages. The key `builtinBrowserEnabled` allows it; it is a boolean, false by default, available since version 2.2553.0. In the Admin Console it is set automatically.

```json
{ "builtinBrowserEnabled": true }
```

Site sign-ins made in the browser stay on the device until cleared. The app also checks the addresses of public sites that open or are framed in the browser against Anthropic's site safety list on `releases.claude.com`, with the query removed from each address.